To join, start or leave a meeting from a Linux app built on the Zoom Meeting SDK, a developer calls `Join(JoinParam&)`, `Start(StartParam&)` or `Leave(LeaveMeetingCmd)`. Registering the meeting callback is done with `SetEvent(IMeetingServiceEvent*)`. Each of those four calls hands back an `SDKError`. Checking the meeting's state uses `GetMeetingStatus()`, which yields a `MeetingStatus`, while `GetMeetingInfo()` supplies an `IMeetingInfo*` pointer. According to the partner-built Zoom plugin's Linux reference in `anthropics/knowledge-work-plugins`, all six methods belong to the `IMeetingService` interface.